Dmitri maintains an older service and wants to remove a helper function that looks unused. His usual method is to delete it, run the build, and hope nothing else depended on it.

Claude Code can be asked about the impact first. The Claude Code prompt library has an example for checking what breaks before you delete:

```text
what would break if I deleted the retryWithBackoff helper?
```

A similar question scopes new work before it starts:

```text
which files would I need to touch to add a dark mode toggle to settings?
```

When Dmitri wonders why a file looks the way it does, he can have Claude Code trace its evolution through past commits:

```text
look through the commit history of internal/auth/session.go and summarize how it evolved and why
```

He substitutes his own function, feature and file names before sending each prompt.